The Competitive Analysis quality standard in Task 1 (Company Research) of Anthropic's initiating-coverage skill, from the financial-services repository, sets five requirements. Claude must analyze 5-10 specific competitors, include both direct and indirect ones, assess relative positioning on key dimensions, identify the company's competitive advantages and vulnerabilities, and use specific data and examples in doing so.